**Q: Can a freshly issued token be refused by the Claude API because of time? I assumed only expired ones were.**

Fresh tokens can be refused too. Workload Identity Federation checks three time claims in the JWT: `exp` must be in the future, while `nbf` and `iat` must be in the past. Those checks allow a skew window of 30 seconds. If the workload host's clock has drifted, Anthropic rejects a token that is valid in every other respect.

The `401` message is always `Authentication failed`, so read the failed step in the Claude Console's authentication history, then decode the token and check the host's clock. When `exp` really has passed, confirm that the identity provider is projecting a fresh token and the SDK is rereading the token file.